An inventory spreadsheet at a publishing house lists plugins by their short lowercase label. One morning a row no longer matches anything, because an editor renamed a plugin she owns, and Amara, who runs the sheet, has to repair it by hand.

In the Plugins API for Claude Enterprise organizations, a Plugin's `name` is a lowercase identifier that is unique within its plugin marketplace, the one given by `marketplace_id`. Its stability depends on ownership. An organization-owned Plugin keeps its `name` for its whole lifetime. A member-owned Plugin's `name` changes when its owner renames it in claude.ai, while its `id` stays the same.

Amara should key the sheet on `id`, a value such as `plugin_01JyHfbRkZvD1gW7oTqXc3Ne`, and show `name` next to `marketplace_id` as a label, since uniqueness is promised only inside a marketplace.